**Q: I'm new to plugins and just installed Context7. How do I get it to kick in when I ask a coding question?**

Add the phrase "use context7" to any prompt where you want current documentation. Context7, Upstash's documentation lookup MCP server offered as a plugin in the Claude marketplace, then supplies up-to-date docs and code examples from source repositories. You write your request as usual and include the phrase, as in these two examples from its marketplace listing:

```
Create a Next.js middleware that checks for a valid JWT in cookies. use context7
```

```
Configure a Cloudflare Worker script to cache JSON API responses. use context7
```

In both cases the task is described in ordinary language, and the words "use context7" follow it at the end.